**Troubleshooting: `bound to a different conversation` with Claude Fable 5.1**

**Symptom.** Requests to Claude Fable 5.1 on the Claude API fail with `bound to a different conversation`, or you suspect that your agent harness (the code that builds each request) modifies earlier turns.

**Cause.** The API applies a prefix check to thinking blocks sent back in the history. A block passes only if nothing before it has changed, and that covers the system prompt, the list of tools and each earlier message. A session without errors is not proof of a clean history, since a failed check might or might not produce a 400 error. Handle both cases in code.

**Diagnosis, option 1: let the API report it.**

1. Add the beta header `thinking-binding-controls-2026-08-01`, which the next setting requires.
2. Set `thinking.block_binding.prefix_mismatch_behavior` to `"drop_block"`. The API then drops blocks that fail the check.
3. Run a session and log `input_transformations` to find the edits the harness makes.

**Diagnosis, option 2: compare requests yourself.** Record the exact requests the harness sends during a few ordinary turns. Each request should match the one before it up to the turns that were appended. Any earlier difference is an edit to track down.

**Choosing the failure behavior.** The same beta setting also accepts `"error"`. With that value the API rejects a request containing a mismatched block and returns a 400 error, so a failed check is visible as a rejection. With `"drop_block"` the invalid blocks are discarded instead.

**Fix.** Stop the edit at its origin: append assistant turns as returned and leave earlier messages, `system` and `tools` unchanged between requests.